**`response.content` versus joined text blocks**

`response.content` holds all the blocks of a Claude Messages API reply, and Python code that uses Agent Skills carries it forward in one of two forms. After a `pause_turn` stop reason it goes back whole and unchanged. For an ordinary follow-up message, the text blocks alone are joined into a string.

```python
# Resuming after pause_turn
messages.append({"role": "assistant", "content": response.content})

# Ordinary multi-turn follow-up
text = "\n".join(block.text for block in response1.content if block.type == "text")
```

In both forms the next request includes the earlier container ID in its `container` parameter.